**Making a host accept the company's limits**

A sysadmin at a logistics firm gets tickets from users whose Claude Desktop sessions on his SSH server say the organization's policy isn't fully applied. The server has its own Claude Code managed settings.

Claude Desktop 3.6556.1 or later checks which permission rules Claude Code applies on the host. A host's managed settings replace the organization's policy unless they include this:

```json
{ "parentSettingsBehavior": "merge" }
```

Adding it there is the fix. `"merge"` applies to every application that starts Claude Code under those settings, so he should check what else they reach. If a `policyHelper` supplies the managed settings, he adds the missing limits to what the helper returns instead.

Once the check passes, a session that still shows the message adds "Your organization's policy applies on `<host>` again."